**Review Checklist for a Zoom REST API Integration**

A reviewer can use these checks on an app that calls the Zoom REST API. Each rests on a rule in the API Architecture guide of the Zoom plugin, the partner-built Claude plugin in anthropics/knowledge-work-plugins that helps plan, build and debug Zoom integrations.

**Does every call authenticate?** No Zoom API request is exempt from the Bearer token. Look for the header on each one:

```
Authorization: Bearer {access_token}
```

**Does the app cope with failures?** Zoom may disable an app that has a consistently high error-to-request ratio. The guide's advice is to build robust error handling and graceful retry logic, so the review should find both in the code.

**Does the code assume that every participant has an email address?** It should not, because Zoom displays the emails of external participants only under certain conditions. At least one of these must hold:

- The participant entered the email when registering.
- The host supplied it by way of calendar integration, an authentication exception or a breakout room assignment.
- Someone imported a CSV for webinar panelists or attendees.

Outside those cases the address is not shown.

**Do report calls use an accepted time format?** Zoom's ISO 8601 times come as UTC with a Z suffix, such as `2025-03-15T10:00:00Z`, or as local time without it, interpreted through the `timezone` field. Some Report APIs take only the UTC format, so each call should be checked against the endpoint reference.